`[name your gap]` is one of two placeholders in the gap inventory prompt (`prompts/02-gap-inventory.md`) of Anthropic's Claude Code Migration Kit. It stands for the thing the target language demands that the original language let developers keep in their heads. The prompt's examples are ownership and lifetimes when moving to Rust, interface contracts, nullability when moving to TypeScript strict, and error propagation. The other placeholder, `[reviewer model]`, is filled from the Model plan that was signed off at the feasibility gate.